**I remember Claude Desktop rejecting WSL Code sessions outright whenever `allowedWorkspaceFolders` was set. Still the case? Our list comes from the Enterprise Admin Console.**

That blanket refusal applies to versions before Claude Desktop 19.28495.1, which turn down every WSL session while `allowedWorkspaceFolders` is set. From that version on, WSL sessions can run under the key if their requirements are met.

Because your list arrives from the Enterprise Admin Console, one requirement concerns machine policy: `HKLM` must set `disableWslSessions` to `false`. The same rule applies when a bootstrap server sends the list. The session also has to start in or below a folder that an entry names inside the distribution, and the distribution needs `bubblewrap` and `socat`.